Few basic science projects score high on both the amount learned and the generality of what was studied, so a scientist should not expect every project to reach that level. The aim is instead to do well on at least one of the two axes. As examples of the rare landmark discoveries that achieve both, the bio-research plugin's Optimization Function Selection skill in anthropics/knowledge-work-plugins names RNA interference and biomolecular condensates.